**Getting a `400` from Update Bundle Plugins when I include the Bundle's name in the body. Why?**

That Claude Tag API endpoint (beta, Claude Enterprise organizations only) accepts exactly one body field, `plugin_ids`, and any other field returns `400`. What the field does depends on its value:

- A list of IDs replaces the Bundle's plugin list, and repeated IDs are ignored.
- An empty list or `null` clears the list.
- Omitting the field changes nothing.

To strip every plugin from the Bundle, send an empty list:

```json
{"plugin_ids": []}
```

The empty list is written `[]string{}` in Go, `List.of()` in Java, and `--plugin-id '[]'` in the CLI.